**Q: I assumed Claude's web fetch tool always returns text, so I print the data directly. Is that safe?**

No, the fetched document can also be a PDF. In the beta Claude Messages API (`POST /v1/messages`), a `web_fetch_result` block wraps a `document` block whose `source` has two forms. A PDF has `type: "base64"` and `media_type: "application/pdf"`; plain text has `type: "text"` and `media_type: "text/plain"`. Each form puts its payload in a `data` string, so check `source.type` first. A plain text example with placeholder data:

```json
{
  "type": "document",
  "source": {"type": "text", "media_type": "text/plain", "data": "..."},
  "title": null,
  "citations": {"enabled": false}
}
```

The document's `title` may be null. So may `citations`, the citation configuration, whose `enabled` flag defaults to `false`.